**Q: Video subscription in the Zoom Video SDK goes through the user object, so for someone's screen share I'd call `user->GetShareCanvas()`, right?**

No, and the Windows Video SDK guide in the partner-built Zoom plugin (`anthropics/knowledge-work-plugins`) marks this as critical. Subscribing to a remote share uses the `IZoomVideoSDKShareAction*` delivered to your listener, not `user->GetShareCanvas()`. That object arrives in the `IZoomVideoSDKDelegate` callback `onUserShareStatusChanged(pShareHelper, pUser, pShareAction)`. Inside the callback, check whether the status is `ZoomVideoSDKShareStatus_Start`, then subscribe on the action's share canvas:

```cpp
void onUserShareStatusChanged(..., IZoomVideoSDKShareAction* action) {
    if (action->getShareStatus() == ZoomVideoSDKShareStatus_Start) {
        action->getShareCanvas()->subscribeWithView(hwnd, aspect);
    }
}
```